The team behind a real-estate listing writer wants to exercise its error handling by sending Claude a deliberately incomplete request from Java. Simply leaving out the conversation never gets that far, because an `IllegalStateException` appears while the request is being assembled.

That exception is the normal behavior of the Anthropic Java SDK: a builder's `build()` method throws `IllegalStateException` when a required body parameter or property is unset. To omit one on purpose, pass `JsonMissing.of()` to its builder method:

```java
import com.anthropic.core.JsonMissing;

MessageCreateParams params = MessageCreateParams.builder()
    .maxTokens(1024L)
    .model(Model.CLAUDE_OPUS_5_6)
    .messages(JsonMissing.of())
    .build();
```

With `messages` omitted this way, `client.messages().create(params)` gets an error from the API, which is what the test is after. Only some required parameters can be dropped like this. Omitting `model` or `maxTokens` makes `create()` throw, and `createStreaming()` throws for those and for `messages`.